The staging build of a choir's sheet-music library has code for singers who join through its Claude connector, yet connecting it always shows the ordinary login form. The developer needs to trigger the new branch by hand.

That branch depends on one parameter. With signing in with Claude, a beta service, clicking **Continue with Claude** in Claude's dialog box adds `idp_hint=claude` to the request sent to your authorization endpoint. On a test server you add it yourself:

1. As the test Claude account, add the test server to Claude as a custom connector and connect it.
2. When the browser reaches your authorization endpoint, append the parameter to the URL and load it again:

```text
https://auth.example.com/authorize?response_type=code&client_id=CLAUDE_CLIENT_ID&...&idp_hint=claude
```

3. If you built the optional **Continue with Claude** page, click its button.

`CLAUDE_CLIENT_ID` is the client ID that your server uses for Claude, not your OAuth app's client ID.